# Which record answers which question after an Office failure with Claude for M365

Each record available after an Office crash or hang answers a different question. Use this guide to know what to expect from each one when Claude for M365 was active.

**"What was Claude doing when the problem started?"**
Use the chat transcript. The user gets it from the Claude pane by selecting More options, then Download Transcript.

**"Did it really happen, and is it recurring?"**
Use Reliability Monitor, a Windows tool whose daily timeline of app crashes and hangs both confirms the incident and shows how often it comes back.

**"Did the app crash, or did it hang?"**
Use Event Viewer. Under Windows Logs, Application, find entries from `EXCEL.EXE`, `POWERPNT.EXE`, `WINWORD.EXE`, or `OUTLOOK.EXE` close to the time of the problem.

**"Did an add-in use too much CPU or hit a runtime error?"**
Use the Office Telemetry Log. It holds events only if the `EnableLogging` policy was already turned on when the problem occurred.

**"Which of Claude's steps failed?"**
Use your custom OpenTelemetry collector, if your organization configured one for Claude for M365. It can store traces of Claude's actions turn by turn, failed steps included, and you search it by the time of the problem.

One condition narrows the choice: Reliability Monitor, Event Viewer and the Office Telemetry Log exist only on Windows.